Multiply the dollar figure by 100 to get the number for a Claude Managed Agents (beta) session budget, because the amount counts cents. A $5 cap becomes "500", and a $25.00 cap becomes "2500". In the Anthropic Rust SDK, the resulting string is the argument to `.amount(...)` on `BetaMonetaryAmount::builder()`, set when the session is created.

```rust
let cap = BetaMonetaryAmount::builder().amount("500").currency(BetaCurrency::Usd).build(); // $5
```